A 1099 list needs payee-level detail, and a category total alone does not show who was paid. The tax-season-organizer skill in Anthropic's small-business plugin therefore checks what the live QuickBooks MCP connector returns. Records carrying a name, an amount and an account category are enough to proceed. An aggregate-only response means the connector does not support vendor-level queries on that account, so the user is asked to upload a CSV, filtered to the tax year, of the report found under Reports → Expenses: Transaction List by Vendor.